To show how an industry is organized around the company being researched, Claude examines five features. It asks whether the field is fragmented or consolidated, what barriers to entry exist, how much power suppliers and buyers hold, how serious the threat of substitutes is, and what the regulatory environment looks like. Anthropic's initiating-coverage skill, in the financial-services GitHub repository, lists these checks as the industry-structure part of Step 5 in Task 1 (Company Research).